**Q: How do I get structured data back from a subagent in a Claude Code workflow? And why did one of my calls error out before the agent even ran?**

Pass a `schema` option to `agent()`, the function that spawns a subagent in a dynamic workflow script. The subagent then returns JSON that matches the shape instead of prose:

```javascript
const found = await agent('List every .ts file under src/routes/.', {
  schema: { type: 'object', required: ['files'], properties: { files: { type: 'array', items: { type: 'string' } } } },
})
```

The early error may come from Claude Code's check of the schema before it starts the subagent. When it can prove that the schema contradicts itself, the call fails with an error naming the contradiction, and the subagent never starts. One provable case is a `required` key that `additionalProperties: false` rules out.